**Naming rules for service accounts?**

*Can I call mine "Research CI Bot" when I create it through the Claude Admin API?*

No. A service account's `name` is a slug made of lowercase letters, digits, and hyphens, so capitals and spaces are out. It must also be unique in your Claude Console organization. A service account is the non-human member you use for CI jobs and backend services, and its readable label can go in `description`. With the Python SDK's beta namespace (`anthropic>=1.1.0`):

```python
service_account = client.beta.organization.service_accounts.create(
    name="research-ci-bot",
    description="Deploy pipeline for the research team",
)
```

If a script creates accounts repeatedly, a timestamp suffix such as `ci-research-20260826-180659` fits the slug format and avoids collisions. The call requires the `org:admin` OAuth credential; an Admin API key is rejected.